Answers that contain images, charts, quizzes, itineraries or other cards are something an administrator can allow in Claude Desktop on 3P, the third-party deployment, from version 4.4212.0. Finding images works where web search uses Brave, and the cards do not appear in responses recorded with OpenTelemetry. The setting does not govern MCP Apps, the widgets that connectors supply, on the computer: those display at either value. The app calls this boolean "Interactive content", and its managed-configuration key is `mcpAppWidgetsEnabled`.